An engineer syncs Claude session records every night and flags any record whose start time changes. A long-running session keeps tripping the alert, because its start seems to creep later.

This is how `created_at` works on a local session in the Claude Compliance API. The field is an RFC 3339 timestamp in UTC for the session's first retained inference call, which is not necessarily the first call ever made. When the session's activity spans the retention boundary of its child organization (the cutoff past which older calls age out), those older calls stop being reflected. `created_at` then reports the earliest call still retained. That value is always strictly after the boundary and is never the boundary itself.

He should allow `created_at` to move forward in his sync, match records on `id`, and avoid reading the retention cutoff from this field.